Five scenarios for working with Zoom Virtual Agent are laid out in one file: starting the bot through a website campaign, wrapping it in a native Android or iOS app, escalating from the bot to a live agent, governing how URLs are navigated, and running a pipeline that syncs a knowledge base. That file is the high-level scenarios document of the virtual-agent skill, part of the Zoom plugin, a partner-built plugin for Claude found in the GitHub repository anthropics/knowledge-work-plugins.